**Being asked before Claude uses a new tool or site in Cowork**

Suppose you want a Claude Cowork session to check with you whenever Claude is about to use a new tool or open a new site. One approval mode does exactly that. On an account that shows **Chat** and **Cowork** as separate options, open the picker below the message box and choose **Manually approve**. The label **Manual** on the picker refers to this mode.